Tomás is reviewing his first pull request (PR) for the Anthropic SDK for TypeScript. The code runs, yet three things bother him. It breaks one of the project's written rules, it exposes a setting that the author never mentioned, and it alters how things work even when the new feature is disabled. He wonders whether these are nitpicks.

`REVIEW.md` in the anthropics/anthropic-sdk-typescript repository says to report all three as Important, as well as functional bugs. The first is a violation of the repository's `CLAUDE.md`, and the reviewer must quote the rule that was broken. The second is a new public name, parameter or option that the PR description does not list. The third is a behavior change that still applies with the PR's feature switched off.

Tomás files three Important findings and copies the exact `CLAUDE.md` wording into the first.